**`'classic'`, `'arrow'`, `'dashed'`, and `'quote'` borders**

These four `borderStyle` values apply to the `Box` element in a Claude Code mod, a plugin that returns element trees from a `ui.render` hook. The terminal draws them this way:

- `'classic'`: the ASCII characters `+`, `-`, and `|`, with the top edge `+--+`
- `'arrow'`: arrows that point into the `Box`, with the top edge `↘↓↓↙`
- `'dashed'`: dashed lines with blank corners
- `'quote'`: a bar, `▎`, down the left side, with blank cells on the other three sides

```js
borderStyle: 'classic'
```